A developer at a game studio breaks access to the studio's bucket on a Tuesday afternoon and expects an alert within minutes. Hours go by with nothing, and he suspects his handler.

The silence matches how customer-owned storage events are timed in organization webhooks (beta, Claude API). Only Anthropic's check of the bucket starts them, and it runs once a day. An event can therefore trail the actual change by a day or more.

`external_storage.failed` usually shows up about 15 minutes after the check that fails. It isn't repeated by later checks while the bucket goes on failing, so a quiet second day doesn't mean that the problem is gone. `external_storage.recovered` usually comes within minutes of the next daily check that passes. The studio's alerting should count these delays from the check, and allow up to a day or more from the moment the bucket changed.